**Q: How can I confirm that folder trust is what keeps my Claude Code status line from showing, and how do I fix it?**

Start Claude Code with debug logging:

```bash
claude --debug
```

If workspace trust hasn't been accepted, the log contains this line:

```text
Status line command skipped: workspace trust not accepted
```

The message means Claude Code skipped the shell command in your `statusLine` setting, so the bar at the bottom stays blank. To enable it, restart Claude Code and accept the workspace trust dialog. Accepting for the folder itself is enough, as is accepting for a parent directory whose trust extends to the folder.